**Q: New to this. While the latency team from the Claude Cookbook runs, it keeps printing status lines. What do they show, and can I silence them?**

Those lines come from the `report_progress` task inside `run_team`, in the Python notebook "Multi-agent teams under latency pressure and budgets" (September 18, 2026). Every `PROGRESS_EVERY` seconds it prints three things: the elapsed seconds on the team clock, how many agents are running, and the total task-tool calls so far. An agent counts as running when its status is "active" or "waiting".

To turn the lines off, set `PROGRESS_EVERY` to `None` or `0`. The loop checks the value directly:

```python
while PROGRESS_EVERY:  # None or 0 turns the progress lines off
    await asyncio.sleep(PROGRESS_EVERY)
```